**Q: I've been tagging Zoom Rooms by room ID so far. Is there an endpoint that works from a location instead?**

There is. The Zoom Rooms API can assign tags to Zoom Rooms by location ID:

```http
PATCH https://api.zoom.us/v2/rooms/locations/{locationId}/tags
```

Its operation ID is `AssignTagsToZoomRoomsByLocationID`. The per-room counterpart is `PATCH /rooms/{roomId}/tags` (`AssignTagsToAZoomRoom`). Although the path begins with `/rooms/locations`, the Zoom plugin's `rooms.md` inventory in the anthropics/knowledge-work-plugins repository files this call under Zoom Rooms Tags, not Zoom Rooms Location. The inventory also advises checking the Zoom API Hub operation page for the exact scopes before implementation, because scope names are defined per operation.